The consequential-action gate in the `termination-review` skill, part of the employment-legal plugin in Anthropic's `anthropics/claude-for-legal` GitHub repository, is a check on who is using the plugin. It applies before Claude produces a "Go" recommendation or a term-day checklist marked ready. At that point the skill tells Claude to read `## Who's using this` in the plugin's configuration file and see whether the user's Role is **Non-lawyer**. The file is stored at:

```
~/.claude/plugins/config/claude-for-legal/employment-legal/CLAUDE.md
```